**`#compact_before_next_turn` with a token threshold (Anthropic Ruby SDK)**

`#compact_before_next_turn` can be triggered by a size check inside `#each_message` on the Ruby SDK's beta tool runner. It schedules a compaction, which replaces the runner's messages with a summary, and requires the `compact-2026-09-04` beta. The example compacts when a message reports more than 100,000 input tokens. Calling the method while handling the compaction response does nothing, so the threshold doesn't compact twice.

```ruby
runner = client.beta.messages.tool_runner(
  model: "claude-sonnet-5-6",
  max_tokens: 1024,
  betas: ["compact-2026-09-04"],
  messages: [{role: "user", content: "Find every page that mentions rate limits."}],
  tools: [search_docs]
)

runner.each_message do |message|
  runner.compact_before_next_turn if message.usage.input_tokens > 100_000
end
```